The Sentry autofix quickstart for Claude Managed Agents opens pull requests containing a line such as `Fixes SHOP-1A`, where `SHOP-1A` is the Sentry issue's short ID. According to the quickstart, merging does not resolve the issue: Sentry resolves it on the next release that contains the fixing commit. An issue still open after a merge can be settled by creating a release with commits associated, or by resolving it by hand.